**Token numbers for a usage spreadsheet, Claude API, bash. Field names? Streaming too.**

For a non-streaming Claude Messages API call, the response has a `usage` object with `input_tokens` and `output_tokens`. Save the JSON reply in `$response` and read each one with `jq`:

```bash
input_tokens=$(echo "$response" | jq -r '.usage.input_tokens')
output_tokens=$(echo "$response" | jq -r '.usage.output_tokens')
```

A streaming call (`"stream": true`) returns Server-Sent Events in place of that single JSON body. There, the output count rides on the `message_delta` event, which comes just before `message_stop`. In this example the reply used 12 output tokens:

```
event: message_delta
data: {"type":"message_delta","delta":{"stop_reason":"end_turn"},"usage":{"output_tokens":12}}
```